# Briefing: Evidence, Product Review and Deliverables in `/competitive-analysis`

**Subject.** This briefing covers three aspects of the `/competitive-analysis` slash command in the research-agent demo, which is part of Anthropic's GitHub repository anthropics/claude-agent-sdk-demos: where the agent looks for information, what it examines about the product, and what kind of report it is asked to write.

**Where the information comes from.** Under the heading "Research Approach", the command tells the agent to put multiple researcher subagents to work. In this demo a Researcher is a subagent that gathers information from the web. The command lists five kinds of material to cover:

- Company website and official materials
- News and press coverage
- Industry analyst reports
- User reviews and feedback
- Financial information (if public)

**What is examined about the product.** The second part of the command's analysis framework is titled Product/Service Analysis. It looks at key features and capabilities, at pricing strategy and the tiers on offer, and at user experience and reviews. The technology stack is on the list too, with the condition "if relevant". User reviews therefore show up twice in the command, once as material for the researchers to gather and once as a topic of the product analysis.

**What the report must suit.** The "Output Format" heading asks for a report suitable for three purposes. An executive briefing calls for a 1-page summary. A detailed analysis holds the full findings. A comparison matrix places the company or product against its competitors.